A project manager at a transcription-cleanup service for oral-history archives has put "upgrade our first customer" on this sprint's board as a single ticket. The engineer splits it in two and blocks the second half.

The archive was marked as eligible when the service had only the zero data retention (ZDR) terms. Moving it to Enterprise Frontier Safeguards (EFS) ends its ZDR, so two things come before any change to the customer:

1. The service finishes setting up its organization, including the EFS terms.
2. Its Anthropic account team confirms that this customer can be marked for EFS.

Sending the question isn't enough; the service waits for the answer. The blocked half of the ticket holds the steps that end the archive's ZDR, including removing the mark and marking the customer again, and none of them starts before that confirmation.